Two developers at a travel startup run the same planning agent and compare notes. Lucía is asked to approve a shell command that writes a file, while Ben sees a similar command decided with no question at all.

In the Claude Agent SDK's `plan` mode, the route depends on whether auto mode's classifier, a model that reviews actions, is in use. The rule covers two kinds of call when no allow rule approves them: a shell command that isn't read-only, except some critical-path removals, and a `WebFetch` call to a domain that isn't a preapproved documentation domain.

With the review on, which is the default, the classifier approves or refuses the call without the `canUseTool` callback. With the review off, or with auto mode unavailable, the call reaches the callback. They should compare their `useAutoModeDuringPlan` values and auto mode availability.